To make a birdwatching assistant feel alive, its developer waits for each full reply and then fakes a typing animation. Users still stare at an empty screen first.

Event deltas in Claude Managed Agents (beta, header `managed-agents-2026-04-01`) preview an event while it is being generated. They are opt-in for each stream connection, whether session-level or per-thread. The parameter is `event_deltas`, written `event_deltas[]` in curl, `--event-delta` in the CLI, `eventDeltas` in Java and PHP, and `EventDeltas` in C# and Go.

A connection that opts in receives `event_start` and `event_delta` events, which the app can render as they arrive. The server never persists them, so they will not be in the session's event history. A screen that reloads an old conversation has to be built from persisted events such as `agent.message`.